**Responding to exit status `3` in a scheduler**

Exit status `3` tells your scheduler to run `axt-verify` again, because its check of the Access Transparency transparency log (beta) could not complete. Causes include an unexpected response, and network errors, rate limiting or server errors that outlasted the retries. With the `run` command, whatever had been verified is already saved to the state file. After you have had one successful run, escalate a `3` that persists.